The Overview pane in a Claude Code project summarizes the state of the project's threads, the sessions that Claude starts for individual tasks. It shows which threads have finished, which pull requests are ready for review, and which thread is waiting for your answer. Threads that need you appear under **Waiting on you**. Claude Code Projects is in public beta on Pro, Max, Ultra, Team, and Enterprise plans.